**Waiting for a run while printing its progress**

A Python script following a Claude Managed Agents run should stop waiting when `session.status_idle` arrives, and should fail if `session.status_terminated` shows up first, because that means the session never went idle. In the meantime it can print the text blocks of `agent.message` events and the `ev.name` of each `agent.tool_use` or `agent.mcp_tool_use` call. All of these `ev.type` values come from iterating over `client.beta.sessions.events.stream`:

```python
for ev in client.beta.sessions.events.stream(session.id):
    if ev.type == "agent.message":
        for block in ev.content:
            if block.type == "text":
                print(block.text)
    elif ev.type in ("agent.tool_use", "agent.mcp_tool_use"):
        print(ev.name)
    elif ev.type == "session.status_idle":
        break
    elif ev.type == "session.status_terminated":
        raise RuntimeError("Session terminated before going idle.")
```